**Q: Okay, the Claude workflow is merged into my repo. What do I actually type? Is it only for fixing bugs?**

Bug fixes are just one use. With the Claude Code GitHub Action's interactive workflow in place (one with no `prompt` input), write `@claude` in any issue or pull request comment, followed by a request in plain language. You can ask for an implementation, ask a question, or ask for a fix:

```text
@claude implement this feature based on the issue description
@claude how should I implement user authentication for this endpoint?
@claude fix the TypeError in the user dashboard component
```

Claude answers with a comment on that same issue or PR and keeps updating it while working. By default, you need write access to the repository for your mention to start a run.